To save space, a real estate listing assistant stores each Claude reply as a single string, then rebuilds one text block from it for the next request. This shortcut doesn't fit turns in which `claude-sonnet-5` refused and a second model finished the job.

Those requests enable Resumable Messages, a beta feature of the Claude API. After a fallback, whether from a retry on another model or from server-side fallback, later requests must send every complete content block back exactly as it was received. That covers the refusing model's complete blocks, the `fallback` block, and what the second model wrote. A flattened string loses that structure.

The assistant should persist the blocks themselves and replay them unchanged, with the `resumption-2026-10-08` beta header. Duplicate text gets hidden in the display only. The rule concerns complete blocks: an incomplete one, closed in a stream with `incomplete: true`, is left out.